**Q: Which charts can't be left out of an initiating-coverage report?**

Four are mandatory under the Task 5 (Report Assembly) reference of the initiating-coverage skill in Anthropic's anthropics/financial-services repository. Revenue by product is shown as a stacked area chart, and revenue by geography as a stacked bar chart. DCF (discounted cash flow) sensitivity is shown as a heatmap. The fourth is a valuation football field. Including all four is one of the success criteria for the initiation report, which is meant to embed 25-35 charts in total.